When lifts close for wind, a ski resort's agent on the Claude API refunds passes after a manager approves. The approval runs as an async tool, so Claude keeps working and may request the refund early. What should the refund tool look like?

It takes only the refund's ID. In Python:

```python
# Your approval system fills this store. Nothing in the conversation can write to it.
approved_refunds: set[str] = set()


def issue_refund(refund_id: str) -> dict[str, str]:
    if refund_id not in approved_refunds:
        return {
            "status": "failed",
            "content": f"Refund {refund_id} has no approval on record. Nothing was paid.",
        }
    # Payment code goes here.
    return {"status": "completed", "content": f"Refund {refund_id} is paid."}
```

Without an approval on record, nothing is paid. With one, the payment code pays each refund only once and reads the amount and the payee from the resort's own record of the refund. The agent loop puts the returned `status` and `content` in the call's `tool_result` block.